**Recommended values now, changes when you decide**

Some teams hesitate to point a tool at an agent that is already serving users, in case the tool rewrites something. The security check for Claude Managed Agents (beta) changes nothing. What comes back is a list pairing each setting to change with its recommended value, followed by the open questions that you alone can settle. This read-only behavior belongs to the `managed-agents-secure` command of the Claude API skill in Claude Code, invoked as `/claude-api managed-agents-secure`.